Utility models appear in Germany (Gebrauchsmuster), China (shiyong xinxing) and Japan, and each country departs from US patent practice in further ways. Validity and infringement proceedings are bifurcated in Germany, where equivalents are assessed through the Schneidmesser/Kunststoffrohrteil questions. Examination runs through CNIPA in China, which construes claims differently, and through the JPO in Japan, where the doctrine of equivalents is narrower. Europe adds the procedure of its unified patent court (UPC) as of 2023. These differences are set out in infringement-triage, a skill of the ip-legal plugin in Anthropic's claude-for-legal repository.